**43 ready-made workflows for business owners**

An owner who wants to hand Claude the jobs of running and growing a small company, without leaving the software already in use, can draw on a set of 43 workflows that come ready to run. A command starts a job, and so does a plain-English description of what needs doing; Claude then carries it out. The set is packaged as a plugin in the Claude marketplace, listed as Small Business and known in full as Claude for Small Business.